**IP allowlisting: who handles a mistaken block**

IP allowlisting, an Enterprise-only Claude feature, denies access when a request originates from an IP address that isn't in the organization's allowlist of approved addresses. Users in a Claude Enterprise organization who believe they're being blocked in error should contact their IT administrator about it.